The kiosk-style controlled join flow is one of the React Native Meeting SDK scenarios in the partner-built Zoom plugin from Anthropic's knowledge-work-plugins repository. In it, the app runs in a constrained device mode, and meeting flags/settings reduce the meeting controls on offer. For every session the app enforces the same deterministic order of steps:

```
init -> join -> cleanup
```